Installing the deck-creation library is normally unnecessary under Anthropic's pptx skill (`skills/pptx/SKILL.md` in anthropics/skills), because the skill describes that npm dependency as preinstalled. One condition calls for an install, namely a failing `require('pptxgenjs')`. Short of that failure, Claude is told to leave installation alone and use the copy of `pptxgenjs` already present.